The developer portal at claude.ai/directory/manage adds three things for a listing that was submitted to Anthropic's directory before the portal existed. The first is new versions, which the directory scans and, once they're published, serves to the people who have the plugin. The second is a status for each submission, and the third is usage figures for a published plugin. An older listing that isn't moved stays as it is.